# How to log direct and sandbox tool calls separately in the Claude API

An analytics application may let Claude call a query tool in two ways: directly, or from code in the code execution sandbox (programmatic tool calling). These steps set up both paths and record which one each call took.

1. **List both callers on the tool.** `"direct"` lets the model issue the call itself in a `tool_use` block. `"code_execution_20260120"` lets code in a `code_execution_20260120` or later sandbox make it. Without any `allowed_callers` array, `"direct"` is the default. Do not set `strict: true` on this user-defined tool, since that setting rules out a code execution caller.

   ```json
   "allowed_callers": ["direct", "code_execution_20260120"]
   ```

2. **Declare a code execution tool.** Either `code_execution_20260120` or `code_execution_20260521` works. The two strings are interchangeable as `allowed_callers` values, so a request on either version satisfies a tool that lists either caller.

3. **Read `caller` on each `tool_use` block.** This response field identifies which caller invoked the tool, so store it with the log record.

4. **Match sandbox calls against one string.** Response blocks tag the code execution caller as `code_execution_20260120` whichever version the request declared. A log filter that searches for `code_execution_20260521` finds nothing, even when that is the tool version in use.

5. **Narrow the tool later if the logs support it.** Dropping `"direct"` guides Claude to call the tool only from within code execution:

   ```json
   "allowed_callers": ["code_execution_20260120"]
   ```